Baseline latency is one of the measurements used when discussing the speed of Claude models on the Claude API. It is the time the model takes to process the prompt and generate the response, without considering input and output tokens per second. The figure gives a general idea of the model's speed. It is distinct from time to first token, which stops counting when the first token of the response is generated.